Someone making a skill for personal use, for a team or for the wider community has one guide on claude.com written with all three cases in mind. A skill here means instructions, packaged as a simple folder, that teach Claude a specific task or workflow. Readers get practical patterns and real-world examples, along with material that starts at planning and structure and continues to testing and distribution. Anthropic titled it "The Complete Guide to Building Skills for Claude".